A cinema chain's ticket-help backend runs one workload per venue, with identities such as `venue-leeds` and `venue-york`. An administrator wanted to admit them all to the Claude API and entered `Venue-` as the pattern. None of them can sign in.

Two mistakes are at work, both in the `subject_prefix` of the Workload Identity Federation (WIF) rule, the configuration that decides which JWTs may be exchanged for Anthropic tokens. First, `subject_prefix` is compared with the JWT's `sub` claim case-sensitively, so `Venue` and `venue` differ. Second, only a trailing `*` makes it a prefix match, and any other value is an exact match despite the field's name. The working value is `venue-*`.

If exchanges still fail, the rule's `claims` map is the next check: every key in it is compared against the top-level JWT claim of the same name.